**Okay, slightly panicking. I left a Claude agent running all afternoon with prompt caching on, and the latest response says around 4K input tokens. Should I restart it and resend everything?**

No restart is needed on that evidence, because the context has not been lost. On the Claude API, `input_tokens` reports only the part of the prompt that was processed at full price without caching. After hours of work, the rest of the prompt was served from the prompt cache, and it is counted in a different field of the response's `usage` object.

Add `input_tokens`, `cache_creation_input_tokens` (tokens written to cache on this request) and `cache_read_input_tokens` (tokens served from cache). That sum is the total prompt size, and it accounts for the long history that the 4K figure leaves out.